**How to assign a campaign status with the ad-manager skill's cutoffs**

These steps follow the diagnostics reference of the ad-manager skill in Anthropic's Small Business plugin.

1. **Check the working number.** The status rules rest largely on cost per result, which is meaningful only if the result is defined the same way across campaigns. The reference calls cost per closed job the number that matters, but it needs CRM (customer relationship management) data and is often unavailable. Return on spend, which is revenue divided by spend, suits only commerce with reliable purchase tracking.

2. **Use the account's own baseline.** Cutoffs are measured against the account's trailing 90-day average rather than an industry benchmark. The stated reason is that benchmarks from the internet do not know this owner's market.

3. **Apply the rules.** Frequency here means the number of times the average person saw the ad.
   - *Working*: cost per result is within 15% of the trailing average or better, and volume is steady or rising.
   - *Watch*: cost per result is 15-40% worse, or frequency is above 3, or volume has fallen two weeks running.
   - *Problem*: cost per result is more than 40% worse, or the campaign has been spending with zero results for 14+ days.
   - *No verdict*: there is no conversion tracking, or volume is below the reference's minimums.

4. **Account for the season.** According to the reference, seasonality matters more than owners expect, and an HVAC (heating and cooling) account in a July heat wave is not the same account in October. Compare results with the same weeks last year when that data exists, and say so when it does not.